If agent-owned Claude Tag sessions are missing from a Claude Enterprise organization's remote session listing in the Compliance API, a per-user filter is one explanation. Filtering by person compares against a session's owning user, so every session owned by an agent is excluded while the filter is present. The filter in question is `user_ids[]` on `GET /v1/compliance/apps/sessions/remote`. Its values are obtained from List organization users, and one request can carry no fewer than 1 and no more than 10 of them.